A mistyped URL path and an organization whose Security posture results the Compliance API cannot serve look alike to a client, since both produce an identical error body. Parsing that body will not reveal the reason. Any code that reads `GET /v1/compliance/organizations/{organization_id}/security_posture` should hold off on an immediate retry in this situation and must never take the answer as evidence that no security control failed. The error in question is the 404 `not_found_error`.